Priyanka, a freelance grant writer, returns from several months away and goes looking for the place where she used to hand Claude longer jobs. She cannot find it as a separate thing and worries that her client projects have gone with it.

What she remembers is Claude Cowork. According to the FAQ on Anthropic's Claude product overview page, Claude Cowork and chat are now integrated within Claude.ai. The page says everything is where the user left it, and it names five things specifically: chats, projects, artifacts, connectors and skills. For Priyanka, that covers her earlier conversations, the projects she organized for each client and the skills she saved. The instruction Anthropic gives is short: open the app and pick up where you left off.